**Q: I've only used Claude Code to write and edit code. Can it tell me how risky a change is before I make it?**

It can. Ask about impact as a question. Before deleting something, try:

```
what would break if I deleted the retryWithBackoff helper?
```

To scope a feature before starting on it:

```
which files would I need to touch to add a dark mode toggle to settings?
```

Claude Code can also trace how a file evolved by going through its commit history:

```
look through the commit history of internal/auth/session.go and summarize how it evolved and why
```

All three are examples from the Claude Code prompt library. Substitute your own helper name, feature, and file path before sending them.